**How to complete a booking with LetsFG**

LetsFG is a travel plugin for Claude that compares flights and hotels and then books them. These steps follow the booking process as LetsFG describes it.

1. **Choose an option and read the price.** LetsFG states that the price shown is the total you pay.

2. **Look for the e-mail from LetsFG.** The go-ahead is given by e-mail. A single message from LetsFG contains an Approve button, and nothing is booked until you click it.

3. **Press Approve.** After that click, a LetsFG booking agent buys the ticket or the room in your name and sends you the confirmation.

4. **Expect payment to run outside the chat.** Payment takes place on letsfg.co, not in the conversation with Claude. According to LetsFG, neither Claude nor LetsFG sees your card details.

5. **Respond if the price has moved.** When a price changes, LetsFG asks you first. Your card is charged only once the booking is confirmed.

6. **Watch for updates after the purchase.** LetsFG's involvement continues past the confirmation. It tracks delays and cancellations, sends you rebooking options and checks your compensation.

Two points in this sequence rest with you: the Approve click, without which no purchase happens, and the answer to any price change that LetsFG raises.